Legacy ZDR organizations, meaning those with legacy zero data retention, follow a slightly longer path to attach a customer-managed encryption key (CMEK) to a Claude Platform workspace. After selecting the workspace on the Claude Console's Data retention page, select **Standard data retention** so that **Encryption key** appears. Choose the key and click **Save**, then click **Accept** on the data retention terms. As in any organization, attaching the key can't be undone.